**`spend_summary` on pending spend limit increase requests**

`spend_summary` is a field on the request objects returned by `GET /v1/organizations/spend_limit_increase_requests`, the List Spend Limit Increase Requests endpoint in the Claude API's beta organization group. For a request whose status is `"pending"`, the field holds a live summary of spend for the requester, meaning the person who asked for the increase. The guarantee of a live summary is stated for pending requests.